**Which events make a self-hosted Claude Managed Agents server send email? I switched to planning risk detection and want to know the order of setup.**

Two events produce an email, and both come from risk detection. One is a daily check that finds new high-risk sessions. The other is risk detection pausing an agent.

As for order, email comes first. Connect the self-hosted Claude Managed Agents server to an SMTP server, and only then turn on risk detection for your agents. The email setup is a one-time job done on the server itself, so you don't repeat it for each agent.